A manufacturer on Claude Enterprise has separate group configurations for its design, finance, and factory software teams, plus a catch-all. An Owner added the approved plugin repositories to the design team's configuration and marked the ticket as done.

The job is only partly finished. A Claude Enterprise organization that uses group configurations has to place its marketplace lists in every group configuration and in the catch-all as well. The lists are `strictKnownMarketplaces`, the allowlist of Git repositories that may be added as plugin marketplaces, and `blockedMarketplaces`, the blocklist. They are set under **Managed settings** at **Organization settings > Claude Code**. The Owner repeats whichever lists the company uses in the finance configuration, the factory software configuration, and the catch-all. Claude Code applies these lists to its own marketplaces too, including Anthropic's official one.